So that any file ending in `.answer.md` can be taken as a completed answer, the math-proof plugin's `/math-proof:siege` skill does not leave unfinished work under that name. If a worker started writing but was cut off before finishing, the bookkeeping script's `answers` command relocates what it wrote to `DIR/{Q}.partial.md` (`DIR` being the run directory, `{Q}` the query's stem) and lists the query with the status "partial".